**Custom conversation retention period: immediate cutoff, no recovery**

The custom conversation retention period of a Claude Enterprise organization acts on Compliance API local sessions (those run on users' machines) in two ways when it is edited. First, the local session endpoints stop returning activity older than the current period the moment the setting changes, so a shorter value hides older activity at once. Second, each captured message is stored for whichever period was in force when it was captured. A later, longer value therefore cannot restore content that has already expired.